`tool_choice`, a parameter of Claude's Messages API, gained an option named `none` on February 27, 2025. Choosing `none` prevents Claude from calling any tools. Anthropic relaxed a related requirement in the same update: a request that includes `tool_use` and `tool_result` blocks was no longer required to provide any `tools`.